The chosen finisher gave prices for 50 pieces and for 200, and now the customer wants 120. A cost estimator considers picking a figure somewhere between the two.

The `quote-build` skill in Anthropic's claude-for-manufacturing plugin does not do that. The plugin's supplier-bid contract calls each quantity-and-price pair a break, as in its worked example:

```yaml
breaks:
  - { quantity: 50, uom: each, unit_price: 3.10, currency: USD }
  - { quantity: 200, uom: each, unit_price: 2.20, currency: USD }
```

When the quote's quantity matches no awarded break, the skill names the gap, does not interpolate between breaks, and asks the estimator which break applies. An in-between price would be a number the supplier never gave, and the contract's records hold only stated values. For the 120-piece request, the estimator answers the question of which break to use.